**Is the host list for a new agent proxy rule complete?**

A Claude Code agent proxy rule configured with more than 100 host name patterns will not show all of them in the Compliance API feed at `GET /v1/compliance/activities`. The `ccr_agent_proxy_rule_created` activity stops at 100 and signals the omission by setting `hosts_truncated` to true; a capped list of ports is flagged through `ports_truncated`. The patterns that do appear, like `"*.example.com"` and `"api.example.com"`, are lowercased, and internationalized names use ASCII encoding. They are found in the optional `hosts` array.